A university's systems administrator, Tomás, has been asked to bring several departments' Claude accounts under shared oversight. He doesn't know where to begin or whether his plan qualifies.

The feature he needs is Claude's centralized management, which is aimed at IT and admins. It is generally available on Enterprise plans on the web. To begin, Tomás goes to admin.claude.com and starts setup. Once the university enrolls, a parent organization sits above its Claude Enterprise and eligible Claude Platform organizations and manages their domains, single sign-on, directory sync (SCIM) and related security settings. He should get the departments' agreement before enrolling, because enrollment in centralized management can't be undone.